**Identifying the thread in a Claude API session webhook**

When a Claude API beta webhook event concerns a session thread, the thread's ID is in `data.session_thread_id`, and `data.session_id` is present next to it. Three event types have this pair of fields, one each for a thread that is created, idled or terminated. In `data.type` they are named `session.thread_created`, `session.thread_idled` and `session.thread_terminated`.